A role that lacks the section and an organization where customer-managed encryption keys (CMEK) haven't been turned on produce the same symptom in the Claude Console. In both cases, a user picks **Organization** in the dropdown menu atop the Data retention page and still finds nothing for keys. Check the role and the organization's CMEK status when **Encryption keys** doesn't appear after that step.